Labeling mail by a category that Claude picks, prioritizing messages that Claude finds urgent, pulling invoices and dates out as structured data, forwarding a classified email to the right team, and saving thread summaries to a database are all jobs envisioned for the Claude Agent SDK email-agent demo (anthropics/claude-agent-sdk-demos). They are named smart categorization, sentiment analysis, content extraction, decision routing and summarization. The mechanism behind them is the demo's listener pattern, in which TypeScript files handle email events and call Claude subagents.